The **Domains** step of the Claude for Government tenant setup wizard deals with verified email domains. Claude for Government looks at the domain of a person's email address to decide which tenant that person belongs to. At least one verified domain must therefore be registered before anyone besides the administrator can sign in. When Anthropic has already verified the domain the agency plans to use, the tenant administrator can move straight on to the next step.